**Troubleshooting checklist: Claude API returns 400**

Seeing status 400 on a call made with Claude API version `2026-10-21`? Work through these steps:

1. Search the request for the parameters `temperature`, `top_p` and `top_k`.
2. Take out every one that turns up, because this API version removed all three.
3. Put the intended behavior into the prompt as instructions, which is the replacement Anthropic recommends.

The check applies whichever Claude model the request names. Removal by an API version covers every model, so switching models will not clear this particular error.